# How to Draft a Deck from Scratch and Revise It with Claude for PowerPoint

This procedure uses Claude for PowerPoint, the add-in available on Pro, Max, Team, and Enterprise plans. Work done in it is tied to your existing Claude account and falls under that account's usage limits.

1. **Open a blank deck.** Full-deck generation starts from an empty presentation.

2. **Describe your goal.** A prompt such as "Build an internal project update presentation with timeline and next steps" gives Claude a direction. It returns a draft with logical structure and professional defaults, ready for you to refine.

3. **Add outside help where needed.** Connectors pull external context into the deck. Skills apply reusable task recipes. The add-in supports both.

4. **Revise specific slides.** Select a slide and tell Claude what to change, for instance "Add a chart showing the quarterly trend." Claude preserves formatting and surrounding context as it edits, so the entire deck does not have to be regenerated. A request can also cover a range: "Restructure the storyline across slides 4 to 7."

5. **Return to the deck later.** Opening the Claude pane in the same presentation brings back your most recent conversation there, with a notice telling you so. To start over, select New chat.

6. **Carry on in a copy.** If you duplicate the presentation, rename it, or move it to another folder, the pane offers the earlier conversation rather than reopening it. Select Continue to pick it up.

Review the changes before finalizing, since Claude for PowerPoint is not recommended for final client deliverables without human review.